"Context that compounds" is the context-engineering topic of Anthropic's "Claude Code: Advanced" workshop, dealing with the context Claude works with in Claude Code. It has three parts. One is writing CLAUDE.md well, including nested, per-directory memory. Another is using Plan Mode for high-stakes changes. The third is skills, which Anthropic presents as a way to turn a team's tribal knowledge into something Claude knows.